**Customizing which origins the MCP Inspector web backend allows**

The MCP Inspector web backend starts with a default list of allowed origins. Supplying your own list is done through the `ALLOWED_ORIGINS` environment variable, with origins separated by commas. Your value is not appended to the defaults: it takes their place. Any default origin you still depend on therefore has to be written into the variable alongside the new ones, or it is no longer on the allow-list.